**Phase 7: Literature Validation**

Literature Validation is Phase 7 of the risk assessment skill in Anthropic's Bio-Research plugin. It tells Claude to search PubMed to help calibrate a project's risk assessments, looking for four kinds of evidence:

1. Precedents, where someone has done something similar, which reduce technical risk.
2. Biological evidence about the system, which informs biological risk.
3. Technical benchmarks of how well the methods work in practice.
4. Adjacent successes, where someone has solved related problems.